A veteran purchasing agent prefers a vendor she has used for years over the one Claude recommended, and says she is going with it. She expects pushback and has not said who she is. The supplier-quote-request skill of Claude for Manufacturing tells Claude to ask for a name when none was given. The selection record's `decided_by` field holds the name the buyer gives, as given; it is not verified and does not need to be. A decision against the recommendation is recorded without argument, marked in the record like this:

```
follows_recommendation: false
```

The buyer's reason is recorded too, if she gave one. The skill treats a recommendation as something handed back to the buyer, so the agent's stated choice of a supplier on the comparison is what the record captures.